Claude Fable 5 is Balyasny Asset Management's preferred model for the planning and analysis stages in BAMAgent, the firm's internal agent platform. Chief AI Officer Charlie Flanagan gave the reason in September 2026: "A mistake there flows through every deliverable that follows." The firm therefore wants the strongest available model deciding how to break down a problem, which evidence matters, and how to reconcile conflicting signals.